The `index` field in Claude API streaming identifies which content block a text delta applies to. A text delta is a piece of text that arrives while the response streams, and a content block is one part of the response's content. Client code uses `index` to track a specific block and update its content as deltas come in. This description follows the Claude documentation used in the Claude Cookbook guide "Retrieval augmented generation", published July 2, 2024.